**Contract for a knowledge base tool that returns search results to Claude**

This specification covers what a custom tool sends back in the Claude Messages API when it supplies `search_result` blocks, the citable content type with a `source`, a `title` and text `content`. The output travels in a `tool_result` block.

1. **Volume.** Return only the most relevant matches. Passing along every hit risks overflowing the context.
2. **Homogeneity.** If the `content` array of the `tool_result` holds any `search_result`, it holds nothing else. Other block types in that array cause a validation error, even though a user message may freely mix search results with text, images and documents.
3. **Commentary.** A remark from the tool is placed as a text block within one result's own `content` array. In that position it is valid and also citable.
4. **Failure.** A search that fails or finds nothing is answered with an appropriate message in a plain text block, and no error is raised. A model such as `claude-opus-5-6` then explains the empty outcome to the user and the conversation carries on. Rule 2 is not broken, since that array contains no search results.

A successful call with commentary:

```json
{
  "type": "tool_result",
  "tool_use_id": "toolu_01A09q90qw90lq917835lq9",
  "content": [
    {
      "type": "search_result",
      "source": "https://docs.company.com/pricing",
      "title": "Pricing Plans",
      "content": [
        { "type": "text", "text": "The Starter plan costs $10 per user per month." },
        { "type": "text", "text": "Note: this was the only matching page." }
      ],
      "citations": { "enabled": true }
    }
  ]
}
```

For an empty call, the `content` array holds just this block:

```json
{ "type": "text", "text": "No results found." }
```